**Q:** Adding `token_type` to my per-project report was fine, but adding `model` produced a `400`. What decides which limits I'm under?

**A:** Two things decide it in the Usage and Cost Analytics API's project reporting beta (header `analytics-usage-cost-2026-08-24`). The first is whether you group at all: the limits on range and tag count cover requests that group by project, by project tag, or by both, and they don't cover requests that only filter by them. The second is whether `group_by[]` also holds another dimension. Everything counts as another dimension except `claude_project_id`, project tags, `cost_type`, and `token_type`. So `token_type` left your limits alone, while `model` moved the request to the stricter ones: daily or unset buckets, 3 days at most, and a required `ending_at`. Breaking any limit returns a `400` error.